Prerequisites for domain entries (a Claude Tag Bundle's host allow and block rules) add three items to the general Claude Tag API prerequisites. The first is an Enterprise Admin API key in `ANTHROPIC_API_KEY`, holding `read:claude_tag` to read entries and `write:claude_tag` to change them. The second is the Bundle's ID, which begins with `capp_`. The third is an attachment of the Bundle to each channel or workspace where its entries should apply. The API is in beta and open to Claude Enterprise organizations only.